`id`, `email`, `status` and `expires_at` are fields on the invite that the Claude Admin API returns from `client.organization.invites.create` in the Python SDK. Of these, `status` is the one that separates invites later on, since the organization's invite list holds pending, accepted and expired invites side by side. Creating an invite in a Claude Console organization requires, by default, an `org:admin` access token, sent from `ANTHROPIC_AUTH_TOKEN` with `ANTHROPIC_API_KEY` unset.

```python
client = anthropic.Anthropic()

invite = client.organization.invites.create(email="user@example.com", role="developer")

print(f"id: {invite.id}")
print(f"email: {invite.email}")
print(f"status: {invite.status}")
print(f"expires_at: {invite.expires_at}")
```